A team lead looks at a bug fix for the `ant` CLI that works when he tries it by hand. It arrives with no test, it patches one of two copies of the same logic, and it adds a typed-out list of field names that generated code also contains.

Each point appears in `REVIEW.md` of anthropics/anthropic-cli among the issues to report as Important, alongside functional bugs. A behavior change needs a test that fails before the change and passes after it. A fix made to one copy of logic that exists more than once is reported. A hand-written list of fields, variants or names that generated code also carries is reported when a missed member would cause a bug and the list has no tripwire test.

He asks for the failing-then-passing test, the fix in both copies, and a tripwire test for the list.